Inconsistent combinations form the second finding class of the Configuration Interaction Audit, stage 3 of the attack-surface-analysis skill in the Claude Security plugin for Claude Code. They are option assignments that the program accepts without error, warning or documented description even though the code requires them excluded. The consequence takes one of three forms: an enabled feature is made unusable while its code stays reachable, attack surface the combination implies is off remains reachable, or two mutually exclusive features leave an undefined winner.